Consider two repositories. The first imports `@anthropic-ai/sdk` in its TypeScript code, and the second imports OpenAI's SDK. Claude automatically picks up Anthropic's API reference material in the first repository, while the import in the second triggers nothing. A Python project importing the `anthropic` package behaves like the first case. The reference material in question is the `claude-api` Agent Skill, which documents the Messages API and Claude Managed Agents (beta).